"I set this tool to Always allow, so why is Claude asking me?" Hana, a marketing coordinator, had just connected a new asset library and told Claude to upload a banner image. An approval request appeared anyway.

That request is how file transfers with connectors (in beta) behave. When Claude is about to send its first file to a connected app, it asks for approval. This holds even in Auto mode and even when the connector's tool is set to "Always allow." The check is per app, so a second app Hana connects will bring its own first-file request.

She should check the file and the app, then allow the send. After that first file, Claude may send further files to the app without asking, depending on her permission settings. If she wants to know whether later sends will prompt her, those settings decide it.